Late on a Friday, a mobile developer is about to close her laptop. Her Claude Code cloud session holds a day of edits to a checkout screen, none of them sent to the remote repository, and she plans to pick them up on Monday. A warning appears:

```
Work in this session that isn’t pushed can be lost soon
```

A Claude Code cloud session runs in an environment that can expire, and unpushed work and files can be lost when it does. Claude Code gives notice with that message or with a second one, `Files in this session can be lost soon`. Leaving the edits in the session over the weekend therefore puts them at risk. She should push the work now, and make sure any files she needs exist somewhere outside the session's environment.